Pushwoosh ManyMoney is a Claude marketplace plugin that connects an AI client to a Pushwoosh project, and its listing describes two analytical uses. One is diagnosing why a message failed. The other is generating revenue and campaign analytics. The listing says that the user can do both while staying in the chat, with no SQL to write.